Liam, an on-call operations engineer, found that a migration-analysis job ended early. Its background helpers had stopped, and the reported cost was slightly over the ceiling a colleague had configured.

The job had hit the Claude Agent SDK spend cap, set with `maxBudgetUsd` in TypeScript or `max_budget_usd` in Python. At the cap, Claude Code refuses to spawn more subagents (separate agent instances for subtasks), returning `Budget limit reached`, and stops background subagents that are still running. A turn that reaches the cap ends with the result subtype `error_max_budget_usd` and a cost at or above the cap, so a figure over the ceiling is expected. A query under the cap ends with `success` and the estimated cost.

Liam tells the two apart by reading `subtype` on the result message. This holds from TypeScript SDK v0.3.219 and Python SDK v0.2.127.